**Numbers, please: how much time did Airtree's investors say Claude Cowork saved?**

Jackie Vullinghs, a Partner at the venture capital firm Airtree, gave Anthropic three results for the investment team's use of Claude Cowork. Market and competitor research that would have taken two days could be done in minutes. Board meeting summaries, which had taken 30 minutes to write, were done in two minutes. Pre-meeting research that took an hour a day was also done in minutes. These figures are Airtree's own, reported in its customer Q&A with Anthropic, and they apply to the investment team's research and write-up tasks.